**How do I find out if my org can use embedded websites in MCP Apps? And if it works for us, can I tell customers it'll work for them?**

To check your own organization, test with a custom connector, one you add to Claude by URL and whose address matches no directory listing. Where the feature is available, Claude lists the origins declared for your view and asks you to allow them.

Don't extend that result to customers. Your own organization's outcome doesn't tell you what people in other organizations see. For custom connectors, embedded sites are available to a limited set of organizations and not in every conversation, so keep a fallback in the view even after a successful test.